**Claude Opus 5.5 and Opus 5 thinking blocks on other models**

Claude Opus 5.5 and Claude Opus 5 produce thinking blocks that seven of the models with preserved thinking can read: Claude Fable 5.2, Mythos 5.2, Fable 5.1, Mythos 5.1, Opus 5.6, Opus 5.5, and Sonnet 5.6. Two can't: Claude Sonnet 5.5 and Claude Haiku 5.5. On those two, the API drops the Opus blocks for the request without failing it and doesn't bill them.